**Task budgets: what's the header, and is any cloud left out? I'm scoping a Claude project and haven't picked a provider yet.**

Send the beta header `task-budgets-2026-03-13`. One provider is left out: Amazon Bedrock does not support task budgets. The other four platforms carry the feature as a beta:

- the first-party Claude API
- Claude Platform on AWS, which Anthropic operates
- Google Cloud Vertex AI
- Microsoft Foundry

The two AWS options are easy to confuse here. If task budgets are a requirement and you want to stay on AWS, choose Claude Platform on AWS over Bedrock. The feature isn't generally available on any of the four supported platforms, so plan on sending the header on each.